A museum's developer is drafting the words that curators will read when an attachment on claude.ai is rejected. She wants to know where her text appears and whether everyone will see it.

The museum uses file checks, a beta for Claude Enterprise organizations that some can't use, in which its AI security server allows or denies uploads. After a deny, the member usually sees two pieces in order: the server's `deny_reason`, then the organization's custom blocked prompt message. She can put the file-specific explanation in the first and general advice in the second.

One useful tip for that advice is that the refused file isn't sent, and the curator might have to remove it before the typed message will go.

Display isn't guaranteed. Some screens and older app versions can show a general error or no text, so she also publishes the guidance on the intranet.